**Q: I'm building an MCP client that supports Enterprise-Managed Authorization. What happens during the initial login, and do I need to keep anything from it?**

In the Enterprise-Managed Authorization extension for the Model Context Protocol (MCP), login runs against the enterprise identity provider (IdP) in this order:

1. The MCP client redirects the browser to the enterprise IdP.
2. The user logs in at the IdP.
3. The IdP returns an authorization code to the browser, which passes it to the MCP client.
4. The client sends the IdP a token request containing that authorization code.
5. The IdP responds with an ID Token.

At that point the user is logged in to the MCP client, and the client stores the ID Token. Keep it, because the client later exchanges it at the IdP for an ID-JAG (Identity Assertion JWT Authorization Grant).